The `tres-report-analyzer` skill, from the TRES Finance plugin for Claude Code, limits the length of the findings summary that Claude writes for a TRES Finance XLSX report. The total response is to stay under 500 words unless the user asks for more detail. When a report yields many findings, Claude is told to prioritize the top 5 and to mention "N more items" that the user can ask about.